Reviewer agents in the Claude Code Migration Kit's translation step are adversarial. Each file gets two of them, in separate contexts, and they assume the translation is wrong, touch nothing, and cite a rule or a source line for every finding. A third reviewer rules on anything the two don't agree on, defaulting to not-confirmed. Fix agents then apply confirmed findings only, and they flag whatever they can't fix. The arrangement is specified in `prompts/04-translation-kickoff.md`.